**Temporal, Magnitude and Aggregation checks**

Temporal, Magnitude and Aggregation are three checks in the data-sanity gate of the portfolio-rebalance-review skill, from Anthropic's Claude for Financial Advisors plugin. Temporal flags a position valued on a date earlier than its first funding or contribution transaction. Magnitude flags a gain that looks implausible for the asset type and time held, and the mark is confirmed with the advisor before it is used. Aggregation flags a sleeve or household return materially inconsistent with the sum of its parts; one position driving the whole household return while everything else is flat or negative counts as "a signal, not a fact."